# How to render the live preview in a design playground

A design playground, built from the design-playground template of the playground skill in Anthropic's Playground plugin, is a self-contained HTML file whose preview reflects the user's control settings. The template's method is to apply state values directly to the inline styles of a preview element.

```javascript
function renderPreview() {
  const el = document.getElementById('preview');
  el.style.borderRadius = state.radius + 'px';
  el.style.padding = state.padding + 'px';
  el.style.boxShadow = state.shadow
    ? `0 ${state.shadowY}px ${state.shadowBlur}px rgba(0,0,0,${state.shadowOpacity})`
    : 'none';
}
```

**Step 1: get the element.** `renderPreview()` looks it up with `document.getElementById('preview')`.

**Step 2: write numeric values with their unit.** `state.radius` and `state.padding` each have `'px'` appended before they are assigned to `el.style.borderRadius` and `el.style.padding`. Sizes, spacing and radius are the decisions for which the template prescribes a slider, for example border-radius 0–24px.

**Step 3: handle the shadow conditionally.** When `state.shadow` is true, `el.style.boxShadow` is assembled from `state.shadowY`, `state.shadowBlur` and `state.shadowOpacity`. When it is false, the property is set to `'none'`. For on/off features in general, such as showing a border or a hover effect, the template's control is a toggle, while a dropdown serves choices from a set, such as font-family or easing curve.

**Step 4: give the preview a context.** Where it is relevant, display the preview against a light background and a dark one, and include a context toggle.